**Architecture memo: why the report agent on the Claude API owns its loop**

*Context.* The agent has a slow `build_report` tool, and between turns the process also drains an unrelated job queue. The default for custom-tool agents on the Messages API is the SDK tool runner, so departing from it needs a reason.

*Decision.* The team writes a manual agentic loop.

*Reasons.* `build_report` will be an async tool: its call gets an immediate answer with `status: "running"`, and the finished report follows later. Async tools require a manual loop. That alone settles the matter. The queue work points the same way, since interleaving unrelated work doesn't fit the runner's per-turn hooks. Other valid grounds for owning the loop don't apply here but could later: a custom transport, request shapes that the SDK cannot build, per-token streaming where an SDK's runner lacks it, or a wish to avoid the runner's beta status.

*Consequence 1: exit condition.* A response with `end_turn` does not end the loop while `build_report` is still in progress. The loop has to survive so that it can deliver the result.

*Consequence 2: limits on editing history.* With preserved thinking, requests face a prefix check. The running result and the late result both pass. Certain edits can fail, so the agent avoids these known examples:

- introducing or modifying the wait tool entry;
- rewriting a result that precedes a response with a thinking block;
- once a compaction summary exists, dropping or rewriting a call that was still running at that point, or that call's latest result before it.

*Open item.* The effect of a failed prefix check differs between models, so it must be looked up again whenever the agent changes model.